# Secrets and the Enterprise Admin Console

The Enterprise Admin Console is the browser-based place, hosted by Anthropic, where an organization manages its Claude Desktop 3P configuration. In this setup the app downloads its settings after the user signs in and sends model requests to the organization's own inference provider. Secrets belong on devices instead of in these hosted settings.

API keys, bearer tokens, and passwords have no field in the console, and administrators should not type them anywhere else in it. When the console recognizes an API key, token, or secret in any part of the configuration, it refuses to save it. One exception exists: the client secret of a Google Desktop-app OAuth client, entered in the settings for Google sign-in to the provider or to a managed MCP server.

Request headers follow the same reasoning. The console stores every header value and delivers it to users' apps, so headers should hold routing and tenant values only.

A secret reaches the app through a helper script. The administrator installs it on every device, in a folder that only administrators can change, and enters its full path in the field that matches its purpose. On Windows that folder sits under `C:\Program Files`, and the path includes the drive letter, as in `C:\Program Files\Corp\cred-helper.cmd`.

| What the script supplies | Field |
| - | - |
| Credential or header for model requests | **Helper script**, with the **Helper script** credential kind |
| Header for a managed MCP server | **Headers helper script** |
| Confidential OAuth client secret of an MCP server | **Client secret helper script** |
| Environment variables for a local MCP server | **Environment helper script** |

The `managedMcpServers` schema describes the output of the three MCP scripts. In a fleet of macOS and Windows devices, **Helper script** takes the macOS path and **Helper script (Windows)** takes the Windows path.